# Design note: the scope of permissions in Claude Desktop, August 2026

Several Claude Desktop changes in v1.26832.0 (2026-08-06) and v1.28929.0 (2026-08-11) tied a permission to a specific thing: a folder, a command, or a site.

**Per folder: permission modes in Code.** A permission-mode pick used to become a machine-wide default. Version 1.26832.0 changed it to apply to the folder where the user made it.

**Per command: dev servers in the Browser preview.** This rule moved twice.

- v1.26832.0 removed the "Always allow" option. Every new server start asked, and a crashed server asked again instead of restarting silently.
- v1.28929.0 replaced the prompt on every start with one approval for each distinct dev server command. It also took away the ability of scheduled-task runs and other unattended sessions to start dev servers at all.

**Per site: links in Cowork live artifacts.** Version 1.26832.0 put a confirmation in front of any link in a live artifact before it opened in the browser, and its "Don't ask again" option applied per site. The same release gave scheduled tasks in the Cowork sidebar a ⋮ menu that included Mark as unread for the latest run.

**Per folder, set by an administrator.** In third-party (3P) deployments, v1.26832.0 gave each `allowedWorkspaceFolders` entry an access mode. Setting `mode` to `ro` let Claude read and search that folder without changing it, and entries lacking `mode` remained read-write, so existing configurations were unaffected. Enforcement differed by surface. Cowork blocked writes and pointed Claude to the session outputs folder for modified copies. The Code tab applied `ro` to Claude's file tools only; Bash in the Code tab and SSH sessions did not yet enforce it.